After a reorganization, Marek has to give the new data team its own centrally managed coding-tool settings and clear out those of a disbanded team. He wonders whether the disbanded team must also be taken out of the group ordering by hand.

The Claude beta API addresses one RBAC Group's Claude Code managed settings on a single path:

```
GET    /v1/organizations/claude_code/managed_settings/rbac_groups/{rbac_group_id}
POST   /v1/organizations/claude_code/managed_settings/rbac_groups/{rbac_group_id}
DELETE /v1/organizations/claude_code/managed_settings/rbac_groups/{rbac_group_id}
```

`GET` retrieves the group's settings, and `POST` creates them or replaces existing ones. `DELETE` deletes them and also removes the group from `rbac_group_order`, so no separate step is needed. Marek sends a `POST` for the data team and a `DELETE` for the disbanded one.